Every Thursday a scrum master named Owen leaves the team sync with a page of notes in which several people have agreed to do things. The follow-ups get forgotten unless each one becomes a ticket with someone's name on it.

In the Atlassian MCP plugin, which connects Claude Code to Atlassian Cloud products including Jira, one skill handles this chore:

```
/capture-tasks-from-meeting-notes
```

The skill extracts action items from meeting notes and creates assigned Jira tickets. That covers both parts of Owen's problem, because the to-dos are pulled out of the notes and the resulting tickets are assigned. He needs his Atlassian Cloud account connected first, and the plugin respects the Jira permissions he already has. The plugin's listing also suggests a plain prompt for this workflow: "Create Jira tasks from these meeting notes".